**Q: If an AI tool generates my online shop in Hostinger Horizons, what actually takes care of stock, orders and payments behind the scenes?**

Those jobs belong to an e-commerce engine that Hostinger built internally. It handles backend functionality such as inventory, order management, and secure payments. Hostinger integrated Claude with this engine in Hostinger Horizons, its AI-powered website and web app builder, where Claude interprets prompts and generates the code for website components. Anthropic's case study treats this as the most critical part of the integration, and it says the combination made Hostinger Horizons the first ever AI-powered coding tool with integrated online store functionality.